**Q: My cloud scheduled task in Claude Code published an artifact overnight and never asked me. Can my whole team see it now?**

No. A new artifact, meaning a page that Claude publishes, starts private, and nobody else can open it until you share it.

The missing prompt is expected when the run is in auto mode, where a classifier model allows or blocks actions that would otherwise wait for your approval. Once the classifier allows the publish, Claude goes ahead without asking. You're still asked first in some cases, for example when the publish matches an ask rule. The separate rules for publishing artifacts in Accept edits mode don't apply in auto mode. Cloud scheduled tasks in Claude Code are in research preview, so this behavior may change.